A platform engineer at a logistics firm has registered a bucket from the company's own cloud account with the Claude API and now tries to make it usable. The call comes back as an error, and she wants to know whether anything was left half done and where to start fixing.

Her request was `POST /v1/organizations/external_storage/{external_storage_id}/activate`, part of the beta External Storage endpoints, and the reply carried HTTP status 400 with `error_code: "storage_verification_failed"`. That code means the External Storage failed verification, so the request changed nothing. The error's details, of type `BetaStorageVerificationFailedErrorDetails`, include `failed_checks`, an array with one entry per failed check. Each entry has a `check` name, such as `versioning` or `bucket_policy`, and a `message`. She works through that list and corrects each item in her bucket's setup.